**Q: Steps to give one group its own setting for a plugin in Claude Enterprise? Our groups come from our identity provider, if that matters.**

It makes no difference. Groups provisioned from your identity provider through SCIM and groups created manually both appear in the picker and work the same way. As an Owner, or with a custom role that includes managing the organization's libraries:

1. Open Organization settings > Plugins & skills and click the "Inventory" tab.
2. Click the menu button at the end of the plugin's row.
3. Click "Group access…".
4. Click "Add groups" next to Install targeting.
5. Select the group and choose a preference: "Installed by default," "Available to install," "Required" or "Not available."

Group-level plugin access is available on Enterprise plans.